A crash report lands on Renata's desk at a real estate listings company. Her Python script submits listing blurbs to Claude in bulk and then formats the job's finish time and download link, but both values come back empty.

The script uses the Message Batches API, which processes Messages requests asynchronously, and it is reading two fields too early. In the example output of the Claude Cookbook's batch processing tutorial (October 8, 2024), a batch's `ended_at` and `results_url` were `None` while its `processing_status` was `in_progress`. Once the batch had `ended`, `ended_at` held a timestamp and `results_url` took the form `https://api.anthropic.com/v1/messages/batches/{batch_id}/results`.

Renata's fix is to check the status first, using her own batch ID:

```python
import anthropic

client = anthropic.Anthropic()
batch = client.beta.messages.batches.retrieve("msgbatch_01GgqTz9XzriGNHzTSGZsJJ8")

if batch.processing_status == "ended":
    print(batch.ended_at)
    print(batch.results_url)
```